**Q: A colleague told me CKAN MCP Server has two separate DataStore tools plus one for SPARQL. Is that right?**

Your colleague has it right. CKAN MCP Server, the Claude marketplace plugin for CKAN-based open data portals like dati.gov.it, has two DataStore tools: `ckan_datastore_search` and `ckan_datastore_search_sql`. The plugin's listing describes this capability as "DataStore queries for tabular data analysis". The server also includes a tool called `sparql_query`. When looking for that one, note its spelling: of the 20 tools that the listing names, `sparql_query` is the only one without the `ckan_` prefix.